Wei just merged a fix to the instructions Claude follows for triaging bug reports, and a QA teammate asks whether someone needs to re-upload anything before the change takes effect.

No re-upload is needed when the organization's Claude Tag skills live in a GitHub repository registered as a plugin marketplace with **Sync automatically** on. A skill is a set of instructions for a tool or process, and a plugin bundles skills. On a push to the repository's default branch, the updated plugin syncs to the organization automatically. The next new thread in any covered channel uses the updated skill, so Wei's teammate should start a new thread to see the corrected triage behavior.